After a busy wedding season, a florist opens QuickBooks and finds three months of unsorted transactions. Payments are not linked to the invoices they settled, and nothing has been checked against her bank statements.

The QuickBooks in Claude plugin, launched by Anthropic with Intuit on December 8, 2026, is meant for a business that has fallen a few months behind. She can ask Claude to use the plugin for three tasks: work through her bank feed and categorize the backlog, match transactions to invoices and bills, and reconcile her accounts against her bank statements. Reconciling means matching the books to bank activity. A request Anthropic suggests is "Catch me up on my books for November." Claude does the work, and the florist reviews and approves the changes before they are saved in QuickBooks.